When fifty questions about one technical manual go to Claude in a single batch, only the questions need to differ. Giving all fifty requests the same system messages and the same full manual text maximizes what they share, which makes prompt cache hits more likely, though never certain, in the Message Batches API. The marking has to match as well: each request carries identical `cache_control` blocks.